When people tag Claude in a Slack channel through Claude Tag, available on Team and Enterprise plans, the cost comes out of the organization's usage balance rather than anyone's seat. The control that bounds how much of that balance Claude Tag consumes in a month is its monthly spend limit. It does not reach everything: if a member has connected a Claude account and sends Claude a one-to-one DM, that conversation uses the member's own claude.ai account, so the limit doesn't cap it.